Key Relationships and Conversation Starters each have a layout note in the Sales/BD template of the S&P Global plugin's tear-sheet skill. For Key Relationships, Claude is told to consider two columns, with Customers and Vendors on the left and Partners and Competitors on the right, to save vertical space while keeping descriptors visible. Conversation Starters, the suggested questions for the meeting, use indented block-style bullets. The template calls them the payoff of the document and says they should stand out visually.